"We're still investigating — here's what we know so far" is an update worth sending even when nothing new has been learned, because support keeps ownership of the customer relationship after handing an issue to another team. That ownership also means asking the receiving team about progress, raising or lowering severity as the situation changes, and recording every update in the ticket to leave an audit trail. At resolution, support confirms with the customer, updates internal tracking and captures learnings. The customer-escalation skill in Anthropic's customer-support plugin (anthropics/knowledge-work-plugins repository) prescribes these actions as its guard against escalating and forgetting.